**Q: We saved the `slch_` ID of a Claude Tag channel a while back, and now it returns 404 even though the channel is set up. What happened?**

The channel probably has a new ID. The read-only `id` of `anthropic_beta_claude_tag_slack_channel`, a resource of the Anthropic Terraform provider, is the channel's identifier and starts with `slch_`. It does not change for as long as the channel is set up, with one exception: a channel that is not configured can get a new one. A channel that is removed and then set up again also has a new `id`.

The old identifier keeps returning 404, so retrying it will not help. To find the new one, look the channel up by its Slack identifiers, which are `channel_id` and `workspace_id`.